**Identity checks in URL mode elicitation must survive URL modification**

URL mode elicitation is the Model Context Protocol (MCP) mode in which a server gives the client a URL for the user to open, and the server verifies the identity of the person who opens it. MCP version 2026-07-28 adds a requirement for all implementations: the server MUST ensure that the mechanism it uses to determine the user's identity is resilient to attacks where an attacker can modify the elicitation URL.